The script that fetches credentials for a retail chain's analysts is sometimes slow to finish, and the administrator who maintains it wants control over its timing and over whether it runs again for a refresh.

In Claude Desktop on 3P (third-party), such a script is called a credential helper, and three managed-configuration keys in the Connection category cover its timing and refresh:

- `inferenceCredentialHelperTtlSec` is the "Helper script TTL" (time to live).
- `inferenceCredentialHelperTimeoutSec` is the "Credential helper timeout".
- `inferenceCredentialHelperSilentRefreshEnabled` is "Re-run helper for silent refresh".

The script itself is named in a separate key, `inferenceCredentialHelper`. All of these also work with the Admin Console, and unless a label in a key's entry says otherwise, he can deliver them by MDM (mobile device management) profile, local configuration file or bootstrap server.